Revocation of a Tunnels API key comes before migration for any Claude Enterprise MCP tunnel that was installed with one. An Owner or Primary Owner opens **Organization settings > Tunnels** in claude.ai and clicks **Manage keys** under **Tunnels API**. The same cleanup follows each later use of such a key. The reason is Helm: it records the key in its release history Secrets, which leaves the key recoverable from the cluster until it's revoked.